You might return to a Claude Code session expecting finished work after a claude.ai usage limit reset, and find it paused on a permission prompt. That is normal: a task resumed after the reset keeps requesting permissions the same way it did before. You might also find it waiting once more, which happens when the resumed task runs into the limit a second time. Both outcomes are part of automatic continue, available in Claude Code v2.1.234 and later.